Ten minutes should pass between finishing the Terraform apply and asking Anthropic to check a Google Cloud bucket for Enterprise Frontier Safeguards (beta) customer-owned storage. The pause gives the grants made by the setup file, `customer-bucket-setup-gcs.tf`, time to become effective. Two routes run the check afterward: activating the bucket through the Admin API, or using the Claude Console's **Test setup** button, where the result to wait for is **Ready**.